**Q: Our Linux dev box only gets out through a corporate proxy. I put `HTTPS_PROXY` in the repo's Claude settings for SSH sessions from Claude Desktop. Is that the right place?**

A project's settings are the wrong place. In an SSH remote session in Claude Desktop on third-party (3P), Claude Code runs on the host. When a Linux host reaches the inference endpoint only through a proxy, one option is to set `HTTPS_PROXY` under `env` in the SSH user's `~/.claude/settings.json` or in the host's Claude Code managed settings.

Take care if this creates the host's first managed settings: also set `parentSettingsBehavior` to `"merge"` in them. Without it, those managed settings replace the policy that Claude Desktop supplies for sessions on that host.